**Q: I work in a dozen repos. Do I really have to copy my Claude Code sandbox configuration into every one of them?**

No, one file can cover them. Put your Bash sandbox settings in `~/.claude/settings.json`, and Claude Code applies them across your projects. That suits settings you want wherever you work, since Bash sandboxing governs where Claude's shell commands can write files and which hosts they can reach. The alternative, `.claude/settings.local.json`, applies to a single project, so use it only for a setting meant for one repository. Make the edit yourself, outside Claude Code, because a sandboxed command's writes to `.claude` settings files and most of `~/.claude` can fail.